**How to review and remove access to a shared Claude artifact**

These steps apply to artifacts shared through email invitations, a beta feature on Pro, Max, Ultra, Team, and Enterprise plans. Use Claude on the web or Claude Desktop, because Claude for iOS and Claude for Android can't change sharing settings.

1. Open the artifact and click "Shared," the label that the "Share" button takes once an artifact is shared.
2. Find the invited people. Team and Enterprise plans list them under Guests. On Pro, Max, and Ultra plans they usually come right after you.
3. Look under Pending invites for invitations nobody has accepted yet. Point at one, or move to it with the keyboard, to see its expiry.
4. To remove a person, open their access level and select "Remove" (press Tab to reach it by keyboard). Access ends right away. You can also change their access in this menu.
5. To close broader access, open the menu next to "Copy link" and choose "Only people invited." It then reads "Only you" if you haven't invited anyone.

Step 5 leaves added and invited people in place until you remove them. Deleting the chat where you made the artifact may not stop sharing, whereas deleting the artifact ends access for everyone invited.

Other events change access without your action. When an invitation's sender leaves the organization or loses edit access, their pending invitations stop working, but people who accepted stay until someone removes them. When an owner turns off email invitations, invited people are locked out until the setting returns; accepted invitations survive, and pending ones still expire 30 days after sending. Colleagues at a company-verified domain keep access while they're signed in to another organization under your parent organization and "Email invitations within your parent organization" is on.